In Run 2, a total described in prose failed to reconcile, according to the gap inventory prompt of Anthropic's Claude Code Migration Kit. The prompt therefore does not let the orchestrator, the agent that merges the parallel workers' shards into one inventory, narrate how many rows exist. It must show the `wc -l` output for the merged file, which the kit calls a mechanical receipt.